# Comparison: What Zoom's User Messages and Bot Messages Can Do

Two differences separate Zoom's Team Chat API, which posts as an authenticated user, from its Chatbot API, which posts as a bot: what a message can contain and who has to log in. Both are addressed in the API Selection Guide of the team-chat skill in the partner-built Zoom plugin, kept in the anthropics/knowledge-work-plugins repository.

| | Team Chat API | Chatbot API |
|---|---|---|
| Sender shown | Authenticated user | Your bot |
| Buttons, forms, dropdowns | Not supported | Supported |
| OAuth flow | authorization_code | client_credentials |
| User login | Required, with consent | Not needed |

**Interactive components.** "Team Chat API can send buttons" appears in the guide's list of misconceptions. Its correction is that only the Chatbot API supports interactive components, which it names as buttons, forms and dropdowns.

**Login.** A second misconception on the list is "Chatbot API requires user login." The guide answers that the Chatbot API uses the client_credentials flow, so no user login is needed. The app obtains the bot token with its client ID and client secret, without user interaction.

**Both columns in one example.** The guide's sample task management app divides its work along these lines. When a user creates a task, the Team Chat API posts "User created task #123" as that user, a message that contains only text. For due dates, the bot sends "Task #123 is due today [View] [Snooze]" through the Chatbot API. That reminder carries two buttons, View and Snooze, which the Team Chat API could not send.